The type string `bash_20250124` selects the current bash tool on the Claude API, a client tool through which Claude requests shell commands that your application runs. Requests that use it need no beta header. Model support begins with Claude Sonnet 3.7 (retired) and covers every model after it, so all current Claude models accept it. This is the version meant for new integrations. In the Python SDK:

```python
response = client.messages.create(
    model="claude-opus-5-6",
    max_tokens=1024,
    tools=[{"type": "bash_20250124", "name": "bash"}],
    messages=[
        {"role": "user", "content": "List all Python files in the current directory."}
    ],
)
```